**A 200 OK for a FHIR batch can contain failures**

An overall HTTP 200 OK does not mean every operation in a FHIR batch Bundle worked. Anthropic's `fhir-developer` skill, in the Claude for Healthcare plugin, demonstrates this with one entry at 200 OK, one at 404 Not Found and one at 201 Created inside a single reply. Details of the 404 sit in that entry's `response.outcome`, an OperationOutcome resource with a `not-found` error. The reply that holds these per-entry results is the `batch-response` Bundle.

```json
"outcome": {
  "resourceType": "OperationOutcome",
  "issue": [{"severity": "error", "code": "not-found"}]
}
```